On release day, Tomasz, who maintains a small open-source mapping library, wanted six bugs fixed before lunch. He opened claude.ai/code and launched six separate jobs at once, then was surprised at how quickly his plan's limits ran down.

Each of those jobs was a Claude Code cloud session, a session that runs on cloud infrastructure and keeps going after you close your laptop. Running multiple tasks in parallel consumes rate limits proportionately: more simultaneous tasks means faster consumption. Those rate limits are also shared with every other use of Claude and Claude Code in his account, so his chat and terminal work drew on the same limits that morning.

Cloud sessions still suit Tomasz's goal of getting several fixes moving at once. Before starting a batch, he decides how many tasks his remaining allowance can support and starts the most important ones first.